**No single configuration is declared best for every screen-based task**

Which settings suit a given agent is a question that the developer answers by experiment. For computer use on Claude Sonnet 5, the advice is to test against the real use case. Image resolution is one thing to vary in those tests. A further adjustment that can change how the model behaves is the effort parameter, whose levels on Claude Sonnet 5 are `low`, `medium`, `high` (the default), `xhigh` and `max`.